**I've spent a while tuning /review for our NDAs. Our paralegals and the people who request NDAs all screen them a bit differently. Do they each have to rebuild what I did?**

No, you can share your version. Once you have customized the Commercial Legal plugin's `/review` skill in Claude Cowork, it carries your full playbook checklist, your approved jurisdictions and your escalation triggers. Sharing that customized skill with teammates means every requester and every paralegal screens NDAs the same way, against the same positions. It also protects your lawyers' time, since counsel sees only the paper that actually needs them.